**I never hit my limit when I just chatted with Claude, but since I started using Cowork I run out fast. Is it a bug?**

It's expected. Multi-step Claude Cowork tasks, like ones that run code, create files, or use your connected apps and browser, use more of your usage than quick questions, because each step Claude takes uses tokens.

A few habits help. Group related work into one task instead of splitting it across several. Start a new conversation for unrelated work, so Claude isn't carrying extra context. Tell Claude when you only need a quick answer and not a file or finished deliverable. To see where you stand, check your usage in **Settings > Usage**.